**I keep seeing "Covered Models" in Claude data retention discussions. What does that mean, and which models are on the list?**

Covered Models are Claude models that require 30-day data retention unless your organization qualifies to use them with zero data retention (ZDR). Seven models carry the designation:

* Claude Fable 5.2, Claude Fable 5.1, and Claude Fable 5
* Claude Mythos 5.2, Claude Mythos 5.1, and Claude Mythos 5
* Claude Opus 5.6

They are an exception to Anthropic's commitment that conversation content, meaning your prompts and Claude's outputs, is not retained by default. The 30-day requirement follows these models wherever they are offered.